An internal IT helpdesk bot built on the Claude API has dozens of tools, most of them rarely used. Its author wrote a router that adds tool definitions to the request halfway through a chat, once the user's problem becomes clear.

That router edits `tools` mid-conversation. The conversation then pays for a restarted prompt cache, and on Claude models that run the preserved-thinking check (a comparison of the conversation as sent), earlier thinking blocks become invalid.

The form of deferral that stays valid is to declare the tools up front and mark the rarely used ones with `defer_loading`. With tool search, those definitions load only when needed, and the client never has to rewrite `tools` during the chat. Tool search pays once schemas run past roughly 10K tokens; below that size, the search step is overhead.